# Incident review: a cancel button that stalled a research session

This hypothetical review concerns a Python application on Claude Managed Agents (beta, header `managed-agents-2026-04-01`). The primary thread's agent delegated work to subagents, each running in a child session thread.

**What the operator saw.** An admin page listed the threads:

```python
for thread in client.beta.sessions.threads.list(session.id):
    agent = thread.agent
    label = agent.type if agent.type == "advisor" else agent.name
    print(f"[{label}] {thread.status}")
```

The `fact-checker` subagent, the only child still unfinished, was blocked on `requires_action`. The operator pressed its cancel button, which sent:

```python
client.beta.sessions.events.send(
    session.id,
    events=[{"type": "user.interrupt", "session_thread_id": thread.id}],
)
```

**What the platform did.** The pending tool call was closed with the error tool result "Tool execution was interrupted before completion. Please retry." The platform then re-emitted `session.thread_status_idle` with `stop_reason: end_turn`, without sampling the model.

**Where the application went wrong.** It read `end_turn` as a normal finish and expected the primary thread's agent to continue. An interrupted child does not send the report that it sends at the end of an ordinary turn. The primary thread's agent was waiting on this child, and it starts no new turn until something else reaches it. Another thread's report would have served, but none was due.

**Fix.** The cancel handler now follows the interrupt with a `user.message` when no other report is expected.

**Rejected proposal.** One engineer suggested removing `session_thread_id` so that the interrupt would reach the primary thread. Without that field, the event interrupts all non-archived threads in the session, the primary among them, which is far broader than canceling one subagent.